What did my MCP server send back when Claude called its tool through the tunnel? On a Docker Compose deployment of a Claude Enterprise MCP tunnel, the proxy log has the answer. Within 2 minutes of the call, run `docker compose logs --since 2m mcp-proxy | grep "request completed"` and locate the entry with the connector's hostname in `request_host`. Your server's response, such as `200` or `202` for a working tunnel, is recorded in the `status` field.